**Q: What arguments do I pass to look up a meeting before turning it into a Zoom Doc with the Zoom plugin for Claude?**

The "Create a Zoom Doc" example in the partner-built Zoom plugin's zoom-mcp skill, in Anthropic's knowledge-work-plugins repository, makes two calls to Zoom MCP retrieval tools. The first, `search_meetings`, gets a query in `q` and a date range in `from` and `to`, with the dates written in YYYY-MM-DD form:

```text
search_meetings
  q: "Q1 planning"
  from: "2026-03-01"
  to: "2026-03-06"
```

The second, `get_meeting_assets`, gets `meetingId`. As its placeholder shows, that value can be a meeting ID or a UUID:

```text
get_meeting_assets
  meetingId: "MEETING_ID_OR_UUID"
```

Together these calls make up the content-gathering step that comes before the document is created.